Before handing a task to a colleague, a founder of an agricultural-advice chatbot jots down what to expect. The colleague, an admin of their Anthropic organization, is linking the Google Cloud project that sends farm cooperatives' requests to Claude Models on Google Cloud (Google managed). Each request carries a user profile ID that identifies the cooperative as an end customer.

One note matters most. When the colleague returns to Anthropic's Verification Portal to complete verification, the portal might ask what the project is used for. The project serves end customers, so the answer is **Customer use**. The same choice applies to an AWS account that serves end customers.

The colleague shouldn't click through with a guess and plan to correct it later, because changing the answer afterward might require Anthropic support. The link is complete once the portal shows the project as **Linked**.